**Q: Porting my Claude Managed Agents thread code from Python to Go and Java. I used `parent_thread_id is None` to spot the main thread. What's the equivalent?**

The rule carries over: in a Claude Managed Agents (beta) thread list, the thread with no parent is the primary thread, and every other one is a child thread. The field name and the empty value change by SDK language.

Field names are `parentThreadId` in Java, `parentThreadID` in PHP, and `ParentThreadID` in C# and Go.

The empty value is `null` in general, `None` in Python and Rust, `nil` in Ruby, `Optional.empty()` in Java, and `""` in Go.

So in Go, compare `ParentThreadID` with the empty string, and in Java, look for `Optional.empty()` in `parentThreadId`.